**`ActivitySource.StartActivity` around an Anthropic C# SDK call**

`ActivitySource`, from `System.Diagnostics`, starts your own OpenTelemetry spans in C#. Its `StartActivity` method opens a named span, and a `using` block marks the code that the span covers. An Anthropic C# SDK call placed in the block is wrapped by that span. This example sends an event to a session through the beta sessions API.

```csharp
var source = new ActivitySource("MyService");

using (source.StartActivity("summarize_issues"))
{
    // parameters holds a user.message event.
    await client.Beta.Sessions.Events.Send(session.ID, parameters);
}
```